Noor is a junior site reliability engineer learning a new codebase. When Claude Code is in plan mode, she wants to be asked about shell commands herself, because reading them teaches her how the system is put together. She would prefer that to having them reviewed automatically.

The Claude Code permission setting `useAutoModeDuringPlan` governs this. It lets the auto mode classifier review shell commands in plan mode, and setting it to `false` gives her prompts instead:

```json
{
  "useAutoModeDuringPlan": false
}
```

She can put this in her user file, `~/.claude/settings.json`, or in the local file `.claude/settings.local.json`, and an organization can deploy it in managed settings. The project file `.claude/settings.json` is not among its scopes, so that is the wrong place for it.